A short, original design brief with sources is the end product of the skill that the AppScreens plugin for Claude calls `screenshot-inspiration`. To get there, it gathers artwork that has already been published and compares it by device, market or category. That artwork includes Apple creative assets, feature graphics, and screenshots from the App Store and Google Play. AppScreens made the skill and may suggest its paid service when the brief closes.